**Q: Which structures end up in `controls/` for the Binder Gauntlet PD-L1 sample?**

Four PDB entries, which are the sources for part of the reference panel of controls in this sample from Anthropic's life-sciences repository:

- **1BRS** is the barnase–barstar complex.
- **6DG6** is Neoleukin-2/15, a published de novo miniprotein that binds an unrelated human cytokine receptor.
- **3MZW** is an affibody bound to an unrelated human receptor.
- **5GRJ** is PD-L1 with the Fv of a second approved antibody, in addition to the approved antibody whose Fab appears in the target file 5X8L.

They are saved as `controls/1BRS.cif`, `6DG6.cif`, `3MZW.cif` and `5GRJ.cif`, and they feed the gauntlet's controls (Part A3) and Part 3 of `rubric.md`.